Film-festival submissions arrive in two ways: a few late entries that the programming agent handles one by one, and a batch of hundreds at the deadline. The developer wants the same saved eligibility-checking agent on both jobs.

Claude Managed Agents (beta) keeps two separate lists in the `multiagent` block. `subagents.predefined_agents` names the agents that the session's agent can delegate to. `workflows.predefined_agents` names the agents that a workflow, a background program running many agents, can use. Both start empty, they follow the same entry rules, and an agent in one is not added to the other. The checker's ID goes in twice:

```json
{
  "multiagent": {
    "type": "multiagent_20261001",
    "subagents": {
      "type": "enabled",
      "predefined_agents": ["agent_01J8XkN5uT3vHpLqRfWdY2"]
    },
    "workflows": {
      "type": "enabled",
      "predefined_agents": ["agent_01J8XkN5uT3vHpLqRfWdY2"]
    }
  }
}
```

On Amazon Bedrock, the block takes only the `coordinator` type, so this configuration is not available there.